When a tenth customer wants to apply to Anthropic for zero data retention (ZDR), a Claude Platform vendor doesn't redo its setup. Traffic separation and acceptance of the Platform Zero Data Retention terms were finished once, as steps 1 and 2. What the vendor repeats for this end customer is steps 3–6 of the end-customer application flow, beginning with a new user profile and then an enrollment link.